The only marketer at a small software company spends Monday mornings logging into one ad platform after another to see how each campaign did, and he also has to plan and launch the next round. He wants something that handles the whole cycle and gathers the results together. Adspirer, a plugin on the Claude marketplace, presents itself as that kind of help. Its listing calls it a "performance marketing and paid media agent" and says it plans, launches, manages and optimizes campaigns across every major ad platform. The listing also says it reports on all of those platforms in one place, which addresses his Monday routine. Planning, launch, ongoing management, optimization and reporting are all part of what the listing claims for Adspirer.